A finance analyst at a software company on the Claude Team plan is asked which developers and which models drive Claude Code spending. He has heard there is a report for this, but he can't find it anywhere in the organization's analytics.

He is looking for the spend report in org analytics, available on Claude for Teams and Enterprise plans. It shows estimated spend per user and per model, is updated daily, and can be exported as CSV.

His plan explains why it is missing. On Team plans, and on seat-based Enterprise plans (the ones with Standard and Premium seats), the report covers usage-credit spend. Usage credits let people keep working past a plan's usage limit, and the report appears once an Owner turns them on. The analyst asks an Owner to enable usage credits, after which he can export the CSV.